**`drawText` and `drawRectangle` in pdf-lib**

`page.drawText` and `page.drawRectangle` place content on a page in the JavaScript library pdf-lib. In the pdf skill reference of Anthropic's claude-agent-sdk-demos research agent, `drawText` takes `x`, `y`, `size`, `font` and `color`, and `drawRectangle` takes `x`, `y`, `width`, `height` and `color`. Colors come from `rgb`. Items near the top use the page `height` minus an offset. The same example lays out a table by calling `drawText` per cell, raising x across a row and lowering y between rows.

```javascript
const { width, height } = page.getSize();
const helveticaBold = await pdfDoc.embedFont(StandardFonts.HelveticaBold);

page.drawText('Invoice #12345', {
    x: 50,
    y: height - 50,
    size: 18,
    font: helveticaBold,
    color: rgb(0.2, 0.2, 0.8)
});

page.drawRectangle({
    x: 40,
    y: height - 100,
    width: width - 80,
    height: 30,
    color: rgb(0.9, 0.9, 0.9)
});
```